A tutoring product built on Claude through Amazon Bedrock pastes each student's essay into the system prompt, under the grading instructions. A university client keeps the retained conversations in its own bucket. Its reviewers report transcripts in which the feedback discusses an essay they can't find.

This follows from how Enterprise Frontier Safeguards (EFS) works. EFS keeps retained prompts and responses in customer-controlled storage, and whoever holds the S3 bucket and KMS key reviews Safety Cases. When the end customer holds them, the transcripts they receive leave out the platform's system prompt and tool definitions. The tutoring company is the platform, so everything in its system prompt is missing from the university's copy, essays included.

The fix is to keep content from the customer's users out of the system prompt, because the customer's reviewers won't see it there. The essay can go in a user message, while the grading instructions stay in the system prompt.